`Ctrl+X` in agent view and the `claude rm` command both delete a Claude Code background session. In v2.1.206, either method began also clearing the session from the session list kept by the supervisor, the process that restarts background sessions. As a result, the deleted row no longer reappeared after a supervisor restart. Agent view is in research preview, and its keyboard shortcuts may change.